`gpg --show-keys` verifies the signing key downloaded for Anthropic's Claude Desktop apt repository, which installs the Claude desktop app on Linux (beta). The check comes before the repository is registered:

```bash
gpg --show-keys /usr/share/keyrings/claude-desktop-archive-keyring.asc
```

The output should contain exactly one fingerprint, `31DDDE24DDFAB679F42D7BD2BAA929FF1A7ECACE`, which confirms that the key downloaded and belongs to Anthropic.